**Questions and answers: revising lesson files built by Claude Opus 5.5**

*What starting point do these answers assume?*
A Claude Cowork conversation like Claude Academy's plate tectonics example. There, a teacher supplies a photo of a textbook spread, a text file of state standards and a CSV roster showing each student's reading level. The prompt requests an 8–10 slide deck, a 3-question exit ticket (a short check of the standard) shared by the whole class, and three one-page handouts: Level A for below grade, B for at grade and C for above. The handouts keep the same concepts and vary vocabulary and sentence length.

*How finished are the first files?*
Opus 5.5 is stronger at producing and reviewing its own document and slide output, so the files come back more complete and correct on the first pass. Follow-up prompts in the same conversation can refine or expand them.

*Do I have to repeat my rules to add a handout for more learners?*
No. The rules for each version are already stated, and Opus 5.5 keeps to them while adding a new one. A single line is enough. In the example, the teacher asks for Level A-EL, the same as Level A but with a glossary box of the five key terms in English and Spanish and a labeled-diagram question in place of question 3.

*Can the deck open with a different idea?*
Yes. Ask for the reorder. The teacher has the deck rebuilt to begin with surface results (mountains, trenches, earthquakes), cover boundary types second and stay at 9 slides. The file output remains complete after the rebuild.